**Q: People on my team keep running our Claude Code PR review command without a number. What's the recommended way to deal with missing input?**

Handle it in the command's prompt. The command-development skill in Anthropic's plugin-dev plugin advises checking for required arguments in the prompt, suggesting defaults when arguments are missing, explaining the expected argument format, and considering missing or invalid arguments. Its example covers your case, showing a usage message when no PR number arrives in `$1`, the first positional argument:

```markdown
---
argument-hint: [pr-number]
---

$IF($1,
Review PR #$1,
Please provide a PR number. Usage: /review-pr [number]
)
```